A paralegal at a construction firm's legal department is asked to gather whatever is needed to see which parts of a subcontractor's lawsuit have evidence behind them. For a civil element chart, which maps the elements of a cause of action or defense against evidence, the `/claim-chart` skill in Anthropic's claude-for-legal repository lists what Claude loads.

On the legal side, it loads the complaint or counterclaim for the counts actually pleaded and any answer for the affirmative defenses actually pleaded. It also loads the relevant pattern jury instruction source, plus the governing statute if the claim is statutory.

On the factual side, Claude loads the evidence corpus: deposition transcripts, declarations, produced documents and expert reports. The paralegal's folder should therefore contain both the pleadings and the record.